**`initial_events` messages are kept when the sandbox does not start**

`initial_events` is the part of a Create Session request (POST `/anthropic/v1/sessions`) that sends events to a new session in the beta Claude Managed Agents API for Amazon Bedrock. In a session that has an `s3_mount` or `s3_object` resource, the messages the session accepted through `initial_events` are kept even if the sandbox does not start. For that reason they should not be sent again.